**Q: Our ALB is internal, so its addresses are all private. Why would `/login` in Claude Code refuse our Claude apps gateway on EKS as public?**

An internal scheme isn't enough if the load balancer is dual-stack. A dual-stack internal ALB publishes AAAA (IPv6) records in the public range, and the private-network check that `/login` performs requires every address that the gateway name resolves to to be private.

Add this annotation to the Ingress that the AWS Load Balancer Controller manages:

```yaml
alb.ingress.kubernetes.io/ip-address-type: ipv4
```

With `ipv4`, no public-range AAAA records are published, so the check has none to reject. The symptom of getting this wrong is an error beginning `Gateway hosts must be on your organization's private network`.